A new cell shows up at the bottom of your active Jupyter notebook in VS Code, followed by a Quick Pick menu offering **Execute** and **Cancel**. This is Claude asking to run Python from a connected Claude Code CLI session. Choosing **Cancel** or pressing `Esc` means the code isn't executed. The question comes up on every call, so silent execution isn't possible. The tool behind it is `mcp__ide__executeCode` on the `ide` MCP server.